**Trend or one bulk order?**

Suppose a product sells at triple its four-week daily rate over the current week. It may be catching on, or a single buyer may have placed a large order, and the right reaction differs between those cases. Spotting the gap requires measuring units per day twice: once across the last week for current activity and once across four weeks for a steady baseline. These measures are called 7-day velocity and 28-day velocity, and the inventory-planner skill in Anthropic's Small Business plugin calculates both for each item, reading any mismatch as a useful signal.